A tech lead on a small web team keeps leaving the same review comments on code that Claude writes for her project. She asks for tests before the implementation, and a week later she has to ask again. She wants her standard applied the same way on every task.

Scapegoat, a plugin in the Claude marketplace, is aimed at this problem. Its listing describes it as "Consistent code for Claude." According to that listing, every task passes through eight gates, and the plugin enforces hard lines, meaning rules that a change may not cross. Two of the lines it names are "test first" and "nothing silent." The stated purpose is that "the same nitpick is never said twice." She can install it with the "Add to Claude" button on its marketplace page, https://claude.com/marketplace/plugins/scapegoat.